**Renaming a service account through the Claude API's update endpoint is not possible**

Suppose a service account (a named non-human identity in an organization) is called `ci-deploy-bot` and you want to give it a different name. The update call offers no way to do that, since `name` is immutable. You can still rewrite the account's descriptive text through `description` and switch its org-level role through `organization_role`. These two are the only mutable fields of the Claude API's beta Update Service Account endpoint.